A data scientist has a free hour before a meeting and wants to know whether a full answer-quality test will finish, and whether she can watch the score while it runs.

The end-to-end evaluation in the July 2024 Claude Cookbook guide "Retrieval augmented generation" works through 100 questions, has a judge model grade each generated answer, and prints a running accuracy. The recorded summary-indexing run, with Claude 3 Haiku generating and Claude 3.5 Sonnet judging, showed:

```
Processed 10/100 questions. Current Accuracy: 0.8000
```

Early in that run the pace averaged about 4.5 to 6 seconds per question. The guide cautions that evaluations can take a while, that a full run may hit rate limits depending on usage tier, and that current models will give different absolute values. It suggests skipping the full end-to-end evaluation to conserve tokens.